Once a week, a translation service queues whole equipment manuals as batch requests and asks for each one back in a single, very long response. On Claude Opus 5.5 this works because every request carries the `output-300k-2026-03-24` beta header and a large `max_tokens`. After a trial switch to Claude Opus 5.6, those requests return errors.

The header raises the output limit for batch requests on Claude Opus 5.5. It has no effect on Claude Opus 5.6, where extended batch output isn't available, so a request whose `max_tokens` exceeds the standard limit returns an error. The parameter is spelled `maxTokens` in the Java and PHP SDKs and `MaxTokens` in C# and Go.

To run on Claude Opus 5.6, the developer keeps batch output within the standard limit by lowering `max_tokens`. A manual too long for that could be queued as several smaller requests.